A coding assistant may need to remember the conventions of a codebase, a support agent may need to recall a customer's history, and a research workflow may need to build up context over weeks. These three uses appear in the Claude marketplace listing for Mem0, a persistent memory integration. The same listing extends the claim to any use case in which Claude would otherwise reset back to zero.